A treasurer wants to see which stablecoins his company treats as equal to ordinary currency in TRES Finance. Naming the field alone is not enough, because it returns structured data.

The tres-settings-management skill in the TRES Finance plugin for Claude Code lists five organization settings fields that return objects or lists, not scalars (single values). Their sub-fields must be included in the query:

- `peggedStableCoinsToFiat` (`assetName`, `currency`): stablecoins treated as equivalent to fiat.
- `pricingApiSourcePerAsset` (`assetName`, `pricingApiSource`): custom pricing source per asset.
- `netsuiteCurrencySymbolToInternalId` (`currency`, `internalId`): NetSuite currency mapping.
- `simpleMatchingStrategies` (`beforeRange`, `afterRange`): reconciliation time windows.
- `proofOfFunds` (`organizationName`): proof of funds client config.

The treasurer's question uses the first field:

```graphql
query {
  admin {
    orgName
    organizationSettings {
      peggedStableCoinsToFiat {
        assetName
        currency
      }
    }
  }
}
```